**The `ExternalKey` object**

`ExternalKey` is the Claude API object that represents a CMEK (customer-managed encryption key) external key config belonging to the caller's organization. Its scope is the organization, and individual workspaces attach to it. After any workspace references the config, its provider fields become effectively immutable. The reason is decryption: data that has already been encrypted needs that config in order to be decrypted. The Update External Key endpoint returns this object.